A bare `ant apply`, run with no arguments, is the update command in the Linear × Claude Managed Agents quickstart (anthropics/claude-quickstarts). It reconciles every file that the lockfile, `claude-lock.json`, tracks and publishes a new version of the same agent. To change the agent's model, prompt or tools, a developer edits the agent's file, `agents/linear-assistant.md`, and then runs:

```bash
ant apply
```